Standard tool use and programmatic tool calling (PTC) send tool results to different places on the Claude API. Standard tool use places every result in Claude's context, although most intermediate data is never needed again. PTC, in which Claude composes tool calls into a script, returns each result to the running code instead. Claude then receives only the script's final output.